Attribute mapping is the last step in creating the Claude custom SAML app in the Google Admin console for Google Workspace single sign-on (SSO). Here the admin adds one mapping: the Google Directory attribute "Primary email" goes to the app attribute "email". Clicking "Finish" completes the app. This email attribute matters because the address Google sends in it decides which Claude account a person lands in at SSO sign-in.